**Doesn't the MCP tunnel proxy trust system CAs for HTTPS upstreams by default?**

*I've pointed a route at an `https://` MCP server and assumed the proxy would use the machine's usual trust store.*

It doesn't unless you tell it to. In the proxy for MCP tunnels on Claude Platform (research preview), `upstream.tls.include_system_cas` defaults to `false`, and `upstream.tls.ca_file` has no default value. With neither set, the proxy has no trust anchor against which to check the upstream server's certificate.

Any `https://` route therefore needs at least one of them. Point `upstream.tls.ca_file` at a CA bundle for validating upstream TLS, or set `upstream.tls.include_system_cas` to `true` to trust the system CA bundle. You can also configure both, in which case the system bundle is trusted as well as your file.